**Folder grants in the Claude Science desktop app on Windows**

Folder grants in the Claude Science desktop app on Windows are limited to folders on local NTFS or ReFS drives. Network shares, mapped network drives, FAT or exFAT drives (many USB sticks and memory cards) and a whole drive such as `D:\` can't be granted. Files kept in those places can be copied to a local folder or attached in the chat. The app has closed: access ended on December 16, 2026 (January 8, 2027 for Enterprise), and Claude Science is now in Claude.